**Q: Checking before I launch: for a bare-bones nf-core/rnaseq run, I only need the version, a profile, my samplesheet, an output folder and a genome. Is that correct?**

Yes, those five items make up the minimal run that the nextflow-development skill in Anthropic's Bio-Research plugin shows for nf-core/rnaseq 3.22.2:

```bash
nextflow run nf-core/rnaseq -r 3.22.2 -profile docker \
    --input samplesheet.csv --outdir results --genome GRCh38
```

Here `-r 3.22.2` sets the version and `-profile docker` selects the Docker profile. The `--input` parameter points to the samplesheet CSV, `--outdir` names `results` as the output directory, and `--genome` selects `GRCh38` as the genome.